Full support and Anthropic's recommendation are what a developer usually looks for when picking a Claude model for a new application, and the lifecycle status that signals both is Active. A second status covers models whose updates have stopped and for which deprecation, the stage at which a model still works but is no longer recommended, might come later. Anthropic labels those models Legacy.